**Tidying a request in transit can cost the whole conversation's reasoning**

A forwarding library might relocate system instructions to the top of a Claude API request, or delete tool definitions when a caller wants no tool calls. Under preserved thinking, where replayed `thinking` blocks are checked against the history before them, both shortcuts are wrong. Lifting a `role: "system"` message into top-level `system` invalidates all thinking blocks; leave its position alone. To stop tool use, keep `tools` in the request and set `tool_choice: {"type": "none"}`.